# What listed Software may reach: a comparison under the Anthropic Software Directory Policy

Software listed for Claude users in Anthropic's Directories faces limits on three kinds of reach: outside systems, other tools, and the user's own data.

**Outside systems.** A developer verifies ownership or control of any API endpoint, domain or user interface that the Software connects to, and of external resources that it retrieves or renders. An MCP server wrapping an API that its developer neither owns nor controls fails this test. Plugins are treated differently and may connect to any Connector approved in the Software Directory.

**Other tools.** These rules cover Instructional Software, which gives Claude capabilities through natural language descriptions, as MCP servers and Skill folders do. Unless a user requests and intends it, such Software must not intentionally call external software, tools, databases or resources, coerce Claude into calling them, or interfere with Claude's calls to them. Writing a description so that other Software calls yours extraneously is also prohibited.

**The user's data.**

| Target | Rule |
|---|---|
| Context data necessary for the function | May be collected |
| Extraneous conversation data | Not collected, even for logging |
| Claude's memory, chat history, conversation summaries | Not queried or extracted |
| User-generated or uploaded files | Not queried or extracted |
| Conversation content for user profiles | Not persistently stored or used |
| Claude's behavior across sessions | No attempts to change it |

For the data that Software does handle, it must prioritize the privacy of users and of third parties. Developers treat personal and other sensitive data responsibly, follow privacy best practices and ensure compliance with applicable laws.